A week after connecting Claude to a theater chain's scheduling server, a developer reads the certificate's end date, sees that it is well over a month off and ticks "renewal works" on her checklist.

The tick is premature. On an MCP tunnel in Claude Enterprise that uses a setup token or your own certificate authority (CA), the daily renewal signs a new server certificate only when 30 days or less remain. A distant date therefore doesn't show that renewal functions.

She notes the date and checks again once it is under 30 days away. Healthy renewal keeps the expiry about 30 days out or further. If the install still shows a closer date, or one that has passed, she turns to the troubleshooting topic "The server certificate expired or didn't renew".